# Design Note: What Workspace Access Rules on Claude Platform Enforce

When planning access to a Claude Platform workspace, which is a division of an organization's API usage, it helps to know where each rule takes effect. Three rules for organizations that manage members in the Claude Console show the differences.

## Workspace Limited Developer affects the interface only

This role, called `workspace_restricted_developer` in the Admin API, removes certain actions from the Claude Console. For Claude Managed Agents, the member cannot start or open sessions, open memory stores, or manage deployments. On the Files page, the member cannot download or delete files.

The purpose is to reduce accidental exposure to session content. The API is unaffected: through an API key or `ant auth login`, the member can do whatever a Workspace Developer can. A design should therefore never list this role as a security control.

## Claude Code keys depend on membership

In the Claude Code workspace, each user's API key is minted by Claude Code when that user signs in, and manual key creation from the Console is unavailable. Removing the owner from the workspace or the organization makes the key stop working. Workspace keys differ on this point, so an offboarding plan should handle them as a separate item.

## Adding a service account depends on role

Two kinds of people can add a service account to a workspace: an organization admin, or an organization developer who is also Workspace Admin in that workspace. The Workspace Admin role alone is not enough for an organization user. The action is **Add to workspace**, found in the account's menu or on its own page, under Service accounts at `platform.claude.com/keys/service-accounts`. To review one workspace's accounts, filter that list by workspace.